Halfway through writing a handler that would catch Claude's lookup requests, call a search service and pass the results back, the developer of a pub-quiz question generator wonders whether all this plumbing is needed. A second handler, for running small scripts that check arithmetic answers, is next on the list.

Neither handler is required when the app uses Anthropic's server-side tools on the Claude API. A server-side tool runs entirely on Anthropic infrastructure: the developer declares it in `tools`, and Claude handles the rest. Web search / fetch works this way and covers the fact lookups. Code execution works this way too and covers the arithmetic scripts.

The handler pattern still applies to client-side tools such as bash, text editor and memory. Anthropic defines those, but the developer's harness has to execute each call.